**Q: How should I check token usage before a move to Claude Sonnet 5.6? I was going to count tokens on the user messages and call it done.**

Compare whole requests instead. The API can add a different number of tokens for your system prompt and tools on Claude Sonnet 5.6, and counting only the user messages misses that. Take a few complete requests, with the system prompt and tool definitions included, and compare their token usage on your current model and on `claude-sonnet-5-6`.

Do this even if you're coming from Claude Sonnet 5.5, Claude Sonnet 5 or Claude Haiku 5.5. Those three models use the same tokenizer as Claude Sonnet 5.6, but the added tokens can still differ.